**Q: Claude Code mod, `tool.call` hook. What's the difference between `call refused` and `result withheld`? Did the tool run?**

Both lines have the same root cause: Claude Code couldn't copy a value to or from a hook that checks an action, such as your `tool.call` hook. They differ in what happened to the action.

- `call refused`: Claude Code refused the action in your hook's place.
- `result withheld`: whatever the tool did stays done. Claude reads a note instead of the tool's result.

So after `result withheld`, don't assume the action was undone just because Claude never saw its output. Look for the line in the transcript if you started an interactive session with `--plugin-dir`. For a mod installed from a marketplace, read the debug log from `claude --debug`.